**"I can't read that link"**

Ines, a product designer, pastes a link to a feedback thread and asks Claude to act on it. Claude answers that it can't read the link, although the thread opens normally for her.

Channel access explains it. Claude Tag can read a linked thread in a public Slack channel only when Claude is a member of that channel. It can read a private channel's threads only from inside that private channel.

If the thread lives in a public channel, Ines goes to that channel and runs:

```text
/invite @Claude
```

She can then ask again. Her other option is to forward the messages to a channel Claude is in, because Claude reads forwarded messages. For a thread in a private channel, pasting its link in a different channel won't give Claude access.